**Does an open workflow run always keep the session `running`?**

*I've been assuming open run = busy session in Claude Managed Agents (beta), so an idle would mean every dynamic workflow run is closed.*

That assumption holds only partway. A run that is running keeps the session in `running`. The sole `session.status_idle` you can get then has `requires_action`, sent when no thread is working and one is waiting on your client.

A paused run behaves differently: it is still open, yet it doesn't hold the session in `running`. The session can go idle around it, and a loop that breaks on idle will exit with the work unfinished. Keep your own set of open runs, from `workflow_run.created` to `workflow_run.status_ended`, and require it to be empty at an `end_turn` idle before you stop.